The Description-Discernment loop in Claude Academy's AI Fluency Framework is a four-step cycle applied to each task in a project with Claude:

1. **Describe** clearly what is needed.
2. **Discern** the quality of what Claude returns.
3. **Refine** based on that discernment.
4. **Integrate** one's own expertise and judgment.

The person continues the loop for every task until the project is complete.